**Quick check: both functions in the Zoom plugin's Phone API Service Pattern send a bearer token and throw on a failed response?**

Yes. In this example from the Zoom plugin in Anthropic's knowledge-work-plugins repository, `getCallHistory` and `getCallElement` each take the OAuth access token as their first argument and send it in the `Authorization` header:

```javascript
headers: { Authorization: `Bearer ${accessToken}` },
```

Each function then tests `res.ok` on the fetch response. When it is false, the function throws an error that names the endpoint and includes the HTTP status:

```javascript
// in getCallHistory
if (!res.ok) throw new Error(`call_history failed: ${res.status}`);

// in getCallElement
if (!res.ok) throw new Error(`call_element failed: ${res.status}`);
```

The JSON body is parsed only after that check has passed.